**Skills in the productivity plugin**

The productivity plugin in Anthropic's knowledge-work-plugins repository includes two skills. The first, `memory-management`, is a two-tier memory system in which `CLAUDE.md` holds working memory and a `memory/` directory holds deep storage. The second, `task-management`, provides markdown-based task tracking and relies on a shared file named `TASKS.md`.